*Keeping Claude's Slack setup in git. If I delete a line from the file, should the sync just stop sending that setting?*

Omitting it isn't enough, because the Claude Tag API (beta, Claude Enterprise organizations only) keeps the value of any setting you leave out. A sync compares each returned channel's stored values with your configuration, sends the settings that differ, and clears undeclared ones by setting them to `null`.

Two things are exempt. The reply mode can't be cleared, so leave it out unless you declare one. An environment refused with `runner_pool_restricted` gets reported to an organization owner while you resend the other settings.

Be aware that a sync can end Claude's running sessions or let Claude answer where it didn't before.